**Can I delete `max_uses` from this Python snippet?**

*A coworker handed me this for the Anthropic Python SDK. I'm new and unsure which parts of the tool entry matter.*

```python
client = anthropic.Anthropic()

response = client.messages.create(
    model="claude-opus-5-6",
    max_tokens=4096,
    messages=[{"role": "user", "content": "What's the weather in NYC?"}],
    tools=[{"type": "web_search_20250305", "name": "web_search", "max_uses": 5}],
)
print(response)
```

You can. The tool entry needs only `type` and `name`. Here `web_search_20250305` selects the basic version of web search, and `web_search` is the tool's name. The optional `max_uses` caps the number of searches in one turn, at five in this case, so keep it if you want that limit enforced. The rest is a Messages API call to `claude-opus-5-6`, with the tool passed in `tools` so the answer can draw on current web content.